**How long does Claude keep a cached prompt around, and is that enough for an unattended agent?**

The prompt cache's default lifetime on the Claude Platform is 5 minutes. That fits an unattended agent loop well: its turns come seconds apart, so the discount applies to most tokens on every turn. The picture changes when a person waits between turns, as in an agent that pauses for someone's approval. In that case, count the gaps between consecutive requests in a conversation and choose the duration from what you find. A 1-hour duration exists and costs more to write, at 2x the input price instead of 1.25x, so base the choice on your counted gaps.